**Q: I tried `| head -n 3` on an `ant` list to grab three agents and got a chopped-off fragment of JSON. What should I do differently?**

Ask for JSON Lines. When piped, a list command in the Claude API's `ant` CLI defaults to indented JSON, which spreads each item over several lines, so `head` cuts through the middle of one. With `--format jsonl`, every item occupies exactly one line of JSON, and line-based tools such as `head` and `grep` return whole items:

```bash
ant beta:agents list --format jsonl | head -n 3
```

This is the format to use whenever a script parses list output. You also don't have to fetch pages yourself, since `ant` paginates list endpoints automatically. Agents are a beta resource, which is why the command carries the `beta:` prefix.